**Go-to-market connection in Claude Tag**

The Go-to-market connection is what lets Claude Tag pull account and deal records into a Slack channel. Salesforce, HubSpot and Gong are examples of this connection type. It is required for the deal-state use case, which covers account status answers, stalled-deal lists, pre-call briefs and weekly pipeline digests. If the channel does not have it, an admin can add the missing connection.